An inventory agent for a warehouse chain runs on the Claude API in one region and on Amazon Bedrock in another. The developer wants it to gain and lose tools between turns, and hopes that one configuration will cover both deployments.

Mid-conversation tool changes, a beta on models such as claude-opus-5-6 that support mid-conversation system messages, need a beta header, and the two headers differ in reach.

`inline-tools-2026-09-15` works on the Claude API, Claude Platform on AWS, Claude Models on Google Cloud (Anthropic managed) and Microsoft Foundry.

`mid-conversation-tool-changes-2026-07-01` works on those four, and also on Amazon Bedrock and Claude Models on Google Cloud (Google managed).

The Amazon Bedrock deployment therefore sends `mid-conversation-tool-changes-2026-07-01`. The Claude API accepts both headers, and on a platform that accepts both, the one to send is `inline-tools-2026-09-15`. The header is best set per deployment.